While reviewing a state's config file, a QA tester notices that some document links are empty and that the download method differs from another state's file. She asks whether these are mistakes. For the fraud-detection skill in Anthropic's healthcare plugin (anthropics/healthcare), both follow rules in `state-policy/CRAWL.md`. In each `<state>.json` config, the `fetchVia` field is `"browser"` if curl gets a 403 from the state's site and `"curl"` otherwise; curl often gets 403s on state sites. Inside the `docs` list, each entry's `url` holds the actual PDF href when Claude found it, and is left `null` when reaching the PDF needs a deeper click. A `null` link therefore marks a document whose direct address was not yet captured.